A developer adapting Anthropic's Claude for Financial Advisors plugin wants to speed up lookups by sending two questions to CAISey, CAIS's assistant, at the same moment in one conversation. The plugin's file `providers/cais/ask-caisey.md` rules that out: a thread takes one call at a time, each sent after the last has answered.

The file also fixes where later questions go. A read of CAIS, which queries CAISey through the `ask_caisey` tool, opens a thread with its first question, and the opening answer returns a `session_id`. Everything else the read asks goes in that same thread with that `session_id`. Two kinds of message qualify. One is the reply naming the household, sent when CAISey asks which household is meant. The other is the read's one follow-up for fields the first answer did not state. The developer's code has to wait for each answer before sending the next call.